**Fields of the toolUse part (Claude on Amazon Bedrock)**

The `toolUse` part, which Claude on Amazon Bedrock includes in an assistant message to request a tool call, carries three fields:

- `toolUseId`: a unique identifier for the request.
- `name`: the exact tool name, taken from the JSON schema you defined, that Claude wants to call.
- `input`: a dictionary of arguments to hand to your tool function.

For a clock tool, `name` could be `get_current_datetime` and `input` could set `date_format` to `"%H:%M:%S"`.